**Finding skill and artifact activity**

When the goal is artifact activity across an organization, the endpoint is GET /v1/organizations/analytics/artifacts, the result type is `BetaAnalyticsArtifactActivitiesPageCursor`, and the Anthropic TypeScript SDK method is `artifacts.list`. For skill activity, the endpoint changes to GET /v1/organizations/analytics/skills, the type to `BetaAnalyticsSkillActivitiesPageCursor`, and the method to `skills.list`. These two beta methods are reached through `client.beta.organization.analytics`.

```ts
// GET /v1/organizations/analytics/artifacts
client.beta.organization.analytics.artifacts.list({ ...params })
// GET /v1/organizations/analytics/skills
client.beta.organization.analytics.skills.list({ ...params })
```